`anthropic.NewClient(option.WithoutOpenTelemetry())` returns an Anthropic Go SDK client that has OpenTelemetry switched off. The option takes no arguments and is supplied when the client is constructed. A program can hold such a client next to another one that is configured with a tracer provider for tracing:

```go
client := anthropic.NewClient(option.WithTracerProvider(provider))
quietClient := anthropic.NewClient(option.WithoutOpenTelemetry())
```